Can a Python application run the computer use tool with Anthropic's official SDK? It can, and the same is true of the browser use tool. The Anthropic Python SDK, installed with `pip install anthropic`, runs both of them by way of the SDK toolsets. Instructions for doing so are in Anthropic's guide "Browser and computer use with the SDK toolsets."